**Directory connectors and custom connectors in Claude**

Directory connectors and custom connectors run on the same infrastructure in Claude. Both are MCP servers that people use as connectors. A directory connector is published after Anthropic approves it, so people find it in Claude. A custom connector is added by a user or an organization Owner who enters its URL, with no review by Anthropic. A developer can also offer a server in both forms.